**Q: I have a sandbox organization and a production organization in the Claude Console. I'll just link my Ultra plan's API credits to the sandbox for now and switch in settings later, right?**

That switch isn't self-service. For the monthly API credits, a Max, Ultra, or Team plan can link only one Claude Console organization, and you can't change the linked organization yourself. Changing it later means contacting support. Choose the organization you plan to build in from the start. The limit also runs in the other direction: each Console organization can receive credits from only one plan, so two plans can't both feed the same organization.